**An agent gets a tool error and no event appears**

When an agent receives an error for a call that left no event, two rules can explain it. Either the agent called the tool directly, outside any script, or the agent or a script named a tool missing from the session, a removed one for example. Neither call runs. A failed call that does have events can point to an MCP server that the API couldn't use. These rules belong to async tools in Claude Managed Agents (beta header `managed-agents-2026-04-01`), where scripts get to files, credentials and the network through calls alone.